An organization that wants Claude Code settings to originate in the Claude admin console has a feature for that purpose, called server-managed settings. A platform team typically reaches this step early in a rollout: in the rough sequence given by Claude Academy's AI-native SDLC playbook, it follows settings and precedence, and permissions and sandboxing come after it.